Every Monday, a program manager at a publisher sends out a new status link, and by Wednesday half the team is reading last week's version from an old bookmark. He wants one address that holds the latest status, and a short account of what moved.

The Project Artifact plugin handles this through a per-project config, a set of saved settings for that project, stored on his machine. Each published status page is backed by one. On a refresh, the plugin re-gathers live state, redeploys the page to the same URL, and reports only what changed since the last render. His team keeps a single stable link and sees the latest status there, while he reads just the differences.